An office manager at a small architecture studio keeps a low-balance prepaid card for online orders, so that a card used at one checkout can't be used for much else. Topping it up before each order is a chore, and she wants an assistant to do the buying.

Shop Pay, Shopify's wallet, builds a limit into each payment when it's connected to Claude Duet. Every purchase Claude Duet makes with Shop Pay uses a one-time card that works only for that purchase, and the card is scoped to the amount she approved.

She asks Claude Duet for the supplies, clicks "Review in Shop Pay" when it asks for approval, and approves. Claude Duet then pays with the one-time card. Shop Pay is available only in Claude Duet, a research preview for Pro and Max plans in the US.